`group_by[]=tags.claude_project[department]` asks the Usage and Cost Analytics API for one row for each value of the project tag whose key is `department`. The text in the final brackets is the caller's own tag key, while `claude_project` stays unchanged. The value begins with `tags.` and a dot, which marks it as the group-by form; a project tag filter begins with `tags[` and is written differently. Grouping by project tag is part of the beta with header `analytics-usage-cost-2026-08-24`.